The example output format in `email-agent/agent/CLAUDE.MD` (email-agent demo, Anthropic's anthropics/claude-agent-sdk-demos repository) shows the agent how to lay out search results. It opens with a count of matching emails. Each email then appears as a bullet holding the bold subject, the sender's address and the `[email:...]` reference, and a second line gives the sent date and time in italics plus a paperclip "Has attachments" note. Its opening lines read:

```markdown
Found 3 matching emails:

- **Quarterly Report Q4** from finance@company.com [email:<d0c43898-d632-3779-b1d1-a2ac8f72d428@company.com>]
  *Sent: 2024-01-15 10:30 AM* | 📎 Has attachments
```